**Shrinking a Claude Enterprise seat count before renewal**

A reduction that waits until renewal is the rule for one type of Claude Enterprise plan: an organization on it cannot drop seats in the middle of its annual term, even though it may add them whenever it likes. The route to an exception is a conversation with Anthropic's Sales team about converting to a sales-assisted plan. This restriction belongs to self-serve Enterprise plans.